**Q: I'm new to this and a bit nervous. If I ask Claude to build a Bloomreach campaign through Loomi Connect, it just saves a draft and doesn't go out to customers, correct?**

Correct. The write tools in Loomi Connect, the Claude marketplace plugin for Bloomreach, create and update Marketing campaigns and scenarios as drafts. Nothing goes live until it is activated in the Bloomreach UI.

The write tools can also manage related Marketing objects, such as filters and catalog items, where permitted. Claude can only change what your Bloomreach user is already allowed to change.

Keep in mind that the draft rule is about Marketing campaigns and scenarios. Search merchandising writes behave differently: they change live search configuration immediately for site visitors.